Jane holds the `user` role in Claude Enterprise organization A and is the primary owner of organization B. Organization A can sign her out through the Admin API's beta endpoint `POST /v1/organizations/users/{user_id}/sign_out`, using its `write:members` key, since her role in A is all that counts. Organization B sending the equivalent request with its own key would be targeting its own primary owner, and would receive a 400 with the error code `cannot_sign_out_primary_owner`.